The experimental Claude Code routine fire endpoint, which starts a saved routine over HTTP, has account prerequisites. The caller needs a claude.ai account on a Pro, Max, Ultra, Team, or Enterprise plan, and Claude Code on the web must be enabled for it. A routine, meaning a saved prompt with repositories and connectors, must also already exist. Routines are created at claude.ai/code/routines.